**Q: We ported our resume client to C#, and it may serialize request JSON in a different order between calls. Field order can't affect billing, can it?**

On one platform it can. With Resumable Messages (beta) on Claude Models on Google Cloud (Google managed), the order of a request's JSON fields can cause another prompt cache write. A change to `max_tokens` can do the same there, so check both if you see unexpected writes.

The parameter's spelling varies by SDK language:

| SDK | Name for `max_tokens` |
|---|---|
| C# | `MaxTokens` |
| Go | `MaxTokens` |
| Java | `.maxTokens()` |
| PHP | `maxTokens` |

In your C# client, look at whether `MaxTokens` or the field order differs between the requests of a turn.